Two sister companies run the same survey-analysis product, and both queue large sets of open-ended answers for Claude to process in bulk. After each moves to a new customer workspace, one company's bulk jobs are rejected while the other's go through.

Both workspaces have Enterprise Frontier Safeguards (EFS) turned on, and on Claude Platform the handling of batches in such a workspace depends on the organization's retention arrangement. The first company's organization has Legacy Zero Data Retention (ZDR), so its EFS workspace refuses new batches. The second company's organization has no Legacy ZDR, so its batches aren't refused.

Acceptance comes with a condition that the second company should know. Anthropic stores the prompts and responses of those batches outside the organization's bucket, even though that bucket is attached to the workspace as customer-owned storage. Before turning on EFS, a team that depends on batches checks whether its organization has Legacy ZDR.